**Does Claude Code usage get tracked at all on Claude Platform on AWS? I clicked around the Console and found no page for it.**

It is tracked, and you didn't miss a page. On Claude Platform on AWS, Claude Code usage shows up in the general usage view, and there is no dedicated Claude Code screen.

Two related capabilities are also not currently available on this platform. One is the Claude Code workspace with automatic rate limits, and the other is the Claude Code Analytics API. If your team's process relies on either of them, it won't carry over to Claude Platform on AWS as it stands. The general usage view is the place to look for Claude Code activity.